**Worked example: reading a telemetry destination's URL and size limit**

The `anthropic_beta_telemetry_destination` data source in the Anthropic Terraform provider (public beta) reports an OpenTelemetry destination, an OTLP/HTTP endpoint that receives spans from an organization's workspaces. Suppose it returns these illustrative values:

| Attribute | Value |
|---|---|
| `endpoint_url` (top level) | `https://otel.example.com` |
| `traces.endpoint_url` | `null` |
| `traces.content_mode` | `"metadata_only"` |
| `traces.max_content_bytes` | `4096` |

*Where do traces go?* The `traces.endpoint_url` attribute is the full URL that the API posts traces to, exactly as registered, and it is `null` when the destination doesn't have one. Because it is `null` here, the API takes the top-level `endpoint_url` and appends `/v1/traces`, which gives `https://otel.example.com/v1/traces`.

*What does 4096 measure?* It is the most bytes of content that one exported span can contain. Content here means model prompts and responses, and tool inputs and outputs. The API shortens longer content to this size before it delivers the span. Had the attribute been `null`, only the API's maximum would apply.

*Is the limit in effect now?* It is not. A destination whose `content_mode` is `metadata_only` keeps its `max_content_bytes` value, and that value applies once `content_mode` is `content`. In this example the 4096 stays stored on the destination. If the mode later became `content`, the API would shorten any span's longer content to 4096 bytes before delivery.